**The `aud` claim in Claude Tag gateway tokens**

`aud`, the audience claim, names the intended recipient of a token that Claude Tag sends to a gateway through federated agent access. It is a JSON array with exactly one element: the gateway address as the console stored it. That stored form is `https://` followed by the lowercase host, with no path and no trailing slash. The gateway should verify it through the audience option of its token library instead of comparing the raw claim to a string.